The owner of a neighborhood bakery wants a chatty newsletter, but Claude's draft sounds like an office memo. Claude defaults to a helpful and professional tone, which may not match what a particular piece of writing needs.

Changing it takes only plain language. She replies, "Make this more conversational." Later, when she needs a firm letter to a flour supplier, the opposite instruction fits: "This should sound authoritative and formal."

Some voices are hard to put into adjectives, so there is a second method: provide an example of writing in the desired style. She can share a past newsletter that she wrote herself and ask Claude to write the new one in that style.